**Types and signatures in the Anthropic Rust SDK**

The CLAUDE.md file of anthropics/anthropic-sdk-rust, Anthropic's Rust client library for the Claude API, states one design principle for hand-written code in a single sentence: "What cannot be right does not compile." A setter is therefore placed on the struct of a variant and never on the enum, and a state that callers can see is a type or an enum, never a private flag.

A related rule forbids helpers for what Rust can already say. A variant of a union gets no `as_x()` or `is_x()` method, and callers use `match`. The standard traits `From`, `TryFrom` and `Into` come before any name of the crate's own. Each conversion has a fixed meaning. `TryFrom` checks, and `from_raw` is the visible way to skip the check. `From` cannot fail and loses nothing, unless its docs list what it drops. No public conversion exists between a stable request type and its beta copy.

Signatures are also meant to "leave room for the next option". A positional argument is something the call can't do without, while a timeout, a limit or a switch is a setter on a builder or on the future. Tuples are ruled out for values that may gain a part, and a `bool` appears only as the one argument of a setter named after it.

Traits that callers implement follow the same idea. Their inputs arrive in one request or context value, which can gain fields, and their methods return `impl Future + Send` so that callers write `async fn`. A trait that only the crate implements is sealed, meaning closed to outside implementations.